A1 Lane, a social publishing plugin in the Claude marketplace, names eight platforms in its listing that it "works today" with and attaches no condition to them: YouTube, X, Pinterest, Threads, Bluesky, Mastodon, Discord and Telegram. Three more carry conditions. Instagram is supported for professional accounts, Facebook for Pages that the user manages, and LinkedIn for personal profiles, marked as limited. The listing says TikTok is in review.